**Pre-sharing a Claude smart report**

Pre-sharing means choosing the recipients of a smart report before it's finished, either while creating it or while it's still generating. Those people can open the report as soon as it's ready, and the admin doesn't have to set up sharing again. Recipients are individual users in the organization, and they open the report through its sharing link. Smart reports are available on Claude Enterprise plans.